**Annotated task plan: patching a C library and its Rust wrapper**

A maintainer asks an agent in Claude Managed Agents (beta) to fix a parsing bug in a C library that also has a Rust wrapper and a small Go command-line client. The environment type is `cloud`, so the work happens in an Anthropic-hosted container. Each step below notes what that cloud sandbox contributes.

1. **Locate the bug.** `git` handles version control, and ripgrep (`rg`) searches the tree quickly. `grep`, `sed` and `awk` are available for stream work.
2. **Apply the contributor's fix.** `patch` applies it and `diff` shows what changed. `vim` and `nano` are installed for manual edits.
3. **Compile the C code twice.** The sandbox carries both GCC 13 and Clang, so the fix can be checked against two compilers. The build can use make, CMake or Ninja.
4. **Rebuild the wrapper.** Rust is present as the stable toolchain (rustup), with Cargo as its package manager.
5. **Rebuild the client.** Go is version 1.27 and uses Go modules.
6. **Bundle the output.** `tar` or `zip` creates the archive, and `jq` or `yq` updates a JSON or YAML manifest.

The maintainer strikes two items from the original request. The first was to load a prebuilt ARM test helper. Cloud sandboxes are x86_64 (amd64) machines running Ubuntu 24.04 LTS, so the helper is compiled from its code instead. The second was to run the test suite inside a container image. `docker` has limited availability in cloud sandboxes, so the tests run directly with the installed toolchains.

The operating system and architecture named here describe `cloud` environments and do not apply to self-hosted sandboxes.